While assembling a Makefile for a coffee-roasting subscription shop, a developer leaves the date in his version header blank. He is calling Claude's admin endpoints by hand to link a Google Cloud Storage bucket and doesn't want to guess.

His calls set up customer-owned storage for Enterprise Frontier Safeguards (EFS), a beta feature in which a bucket in your own cloud account holds a workspace's Sealed Safety Data. For cURL, the date is `2026-10-21`, and the version header always travels with the EFS beta header:

```bash
-H "anthropic-version: 2026-10-21" \
-H "anthropic-beta: efs-2026-10-01"
```

The pair belongs on every Admin API request in the Google Cloud Storage setup, with no exceptions by request type. The two dates differ, so he should copy them exactly: `2026-10-21` for the API version and `efs-2026-10-01` for the beta.